**A conversation about counting Claude image tokens**

"My product photos live at public URLs," a junior developer said. "The Messages API takes them with a `url` source, but Claude's token counting endpoint sends back `invalid_request_error`."

Her colleague explained that `messages/count_tokens` refuses `image` and `document` blocks whose source is `url` or `file`, although the Messages API accepts both. To be counted, an image or PDF has to travel as base64. He showed her a Python SDK version that downloads the bytes first:

```python
import base64
import anthropic
import httpx2

image_url = "https://platform.claude.com/docs/images/vision-example.jpg"
image_data = base64.standard_b64encode(httpx2.get(image_url).content).decode("utf-8")

client = anthropic.Anthropic()

response = client.messages.count_tokens(
    model="claude-opus-5-6",
    messages=[
        {
            "role": "user",
            "content": [
                {
                    "type": "image",
                    "source": {
                        "type": "base64",
                        "media_type": "image/jpeg",
                        "data": image_data,
                    },
                },
                {"type": "text", "text": "Describe this image"},
            ],
        }
    ],
)
print(response.json())
```

"For that JPEG and those three words, `claude-opus-5-6` reports `{ "input_tokens": 1028 }`," he said. "The image block sits in the user message right beside the text block."

She asked whether base64 images always get through. He said they do not. An embedded image block that sets `"oversized_image": "error"` is rejected at count time exactly as the Messages API would reject it, so the counting call is no more lenient than the real one.

"Can I assert in a test that the real request uses exactly 1028 input tokens?"

He advised against it. The count is an estimate, and the number of input tokens used when the message is created might differ by a small amount.